Hana, a translator, downloaded an add-on file for Claude Desktop on an older laptop. Each time she tries to install it, the installation fails.

The file is a desktop extension, a single-click .mcpb package containing a local MCP (Model Context Protocol) server. When an extension won't install, three checks apply. First, she makes sure that she is running the latest version of Claude Desktop. Second, she downloads the extension file again, since the copy she has may be corrupted. Third, she verifies that the laptop has enough free disk space for the installation. With those settled, she tries the installation again from Settings > Extensions.